# Design note: what a custom-connector test in Claude can't confirm about a published listing

**Context.** Our team is testing an MCP server in Claude as a custom connector, added by URL, ahead of publishing it in the Connectors directory. The server has ordinary tools, file transfers, and an MCP App (an interface shown inside Claude) with an entry point and an embedded website.

**What carries over.** Custom connectors run on the same runtime as directory connectors, with exceptions for MCP Apps, file transfers, and skill scanning. Behavior that works now will work once published, unless the feature reads our directory listing or isn't available to every organization.

**Open item: embedded website.** Where embedded sites are available for custom connectors, the website loads in our tests only after the tester allows it. Publication changes the rule. The site then loads only if our listing is Verified and allows the site's origin, so a Community listing would not load it.

**Open item: entry point.** We can see the MCP App's entry point during testing. People who install a Community listing won't, because it stays hidden for them.

**Open item: file transfers.** For a custom connector, Claude transfers no files. We have to test this feature with a connector added from our listing.

**Decisions.**

- We sign off the ordinary tools on the custom-connector test.
- If we publish as a Community listing, the design can't rely on the embedded website or the entry point.
- If we publish as Verified, the listing must allow the embedded website's origin.
- File-transfer testing is scheduled for when our listing exists.